**My script deletes several Claude projects in a row using the Compliance API, and I'd like to log which one each response belongs to. Does the response tell me that?**

It does. When you call `DELETE /v1/compliance/apps/projects/{project_id}` on Anthropic's Compliance API, the response includes `claude_project_id`, a string holding the ID of the Claude project that was deleted. Log that field for each call.

A successful response has this shape, shown with placeholder values:

```json
{
  "id": "id",
  "claude_project_id": "claude_project_id",
  "type": "claude_project_deleted"
}
```

The `id` field beside it carries the same value but is deprecated, so `claude_project_id` is the one your script should read.